A developer building a patent research pipeline prototyped it on the Claude API with Claude Mythos Preview. In that pipeline, a cheaper model does the searching while a stronger one weighs in on strategy. The company now wants to move the work to Claude Models on Google Cloud (Anthropic managed), and the developer needs to know which Fable and Mythos models remain options.

The feature involved is the advisor tool, which lets an executor model (the one doing the task) consult an advisor model for guidance mid-generation. Its Messages API beta on Claude Models on Google Cloud (Anthropic managed) supports six models from these families: Claude Fable 5.2, Claude Mythos 5.2, Claude Fable 5.1, Claude Mythos 5.1, Claude Fable 5 and Claude Mythos 5. Claude Mythos Preview appears in the Claude API list but is absent from the Google Cloud one, so the developer should plan around a listed model instead.